# Reference: the settings pages of the Enterprise Admin Console

The Enterprise Admin Console manages Claude Desktop 3P configuration in a browser, in place of an MDM profile or a bootstrap server. Apart from its limitations, it sets the same configuration keys as those two delivery methods. Seven pages sit under **Organization settings > Desktop 3P**.

**Connection** sets the inference provider, authentication, request headers, models, cost-estimate rates, and **Desktop sign-in**. The other pages can be saved only after a connection is saved.

**Capabilities** has settings for Unified Claude and Code, allowed folders and hosts, permission modes, tool policy, and the built-in browser. It also holds users' own skills and plugins, skill scanning, Design and Slides, organization instructions, and **Claude.ai data import**.

**Connectors** handles managed MCP servers, built-in connectors, users' own MCP servers, and desktop extensions.

**Telemetry & updates** controls telemetry to Anthropic, which is on by default. Usage analytics, OpenTelemetry export, update policy, the relaunch window and re-check interval, and audit log export are on this page too.

**Limits** contains a per-user token limit with its window, and automatic deletion of idle sessions.

**Appearance** sets the banner, end-user attribution, feature announcements, and deprecation warnings.

**Plugins** manages plugin marketplaces.

Some related settings fall on different pages. Users' own plugins are a **Capabilities** setting while marketplaces belong to **Plugins**, and users' own MCP servers are under **Connectors**. Cost-estimate rates are on **Connection**, whereas the token limit is on **Limits**.